With approval in hand, a systems lead at a toy manufacturer can't find where to continue. The original link from the vendor of its Claude-based translation tool is long dead, and nothing in that tool offers a way forward.

Setup for Enterprise Frontier Safeguards (EFS), which is in beta, continues in Anthropic's Verification Portal:

1. Read what getting access changes, before clicking anything.
2. Go to https://portal.anthropic.com and open **Enterprise Frontier Safeguards** under **Programs**.
3. Click the setup button shown there. **Finish setup** is one possible label.
4. Answer how each organization is used, applying the setup guide's definitions of internal use and customer use.

Confirming the program requirements and accepting the terms come next, and the vendor then connects the bucket and key. Reading first matters because the company can't itself undo choices such as selecting **Customer use** or accepting the terms.